The Signals AI MCP Server, which stands behind the Revvity Signals AI listing in the Claude marketplace, enables natural-language interaction with scientific content. The listing names five kinds of content that users can work with this way: experiments, compounds, sequences, materials and scientific results. Revvity Signals AI links Claude.AI assistants to the Revvity Signals scientific intelligence platform.